Companies that need an AI transformation plan, a workforce trained on AI, or high-impact workflows redesigned to leverage AI are the clients of a firm that took up this work after an early 2023 pivot. Those three services came out of the firm's evolution from a leadership training provider. Anthropic's customer case study describes them as the work of Section.